While auditing a Python harness for code that makes Claude API thinking blocks fail their prefix check (the test for unchanged earlier history), search the history-trimming helpers first. Summarizing everything but the last few messages and resending those, as `summarize(messages[:-k])` plus `messages[-k:]` does, gets reported as `compaction_summary` or `tail_kept`. Truncation that preserves the first message, or a summary invisible to the conversation record, is reported as `tail_kept` too. A slice such as `messages[-N:]`, a keep-last rule or a window-size setting points to `rolling_truncation`.